**Where references like `[ref_2]` come from in browser use**

A tag such as `[ref_2]` identifies one element of a webpage for Claude. Tags of this kind appear beside each element when your application returns the page's accessibility tree as text, which is the job of `read_page` in the Claude API's browser use tool (`browser_toolset_20260801`). How much of the tree comes back depends on `filter`. Visible interactive elements alone are requested with `"interactive"`, off-viewport elements are added with `"all"`, and a call without `filter` covers every element that is visible.